While building data-entry forms from a draft protocol, a database programmer wants to label the blood, heart and eligibility fields with full names instead of bare initials. The example abbreviation list in the clinical trial protocol skill, part of Anthropic's life-sciences GitHub repository, writes these clinical and laboratory terms out.

ALT is Alanine Aminotransferase and AST is Aspartate Aminotransferase. ANC is Absolute Neutrophil Count, and CrCl is Creatinine Clearance. LVEF stands for Left Ventricular Ejection Fraction, and QTc for Corrected QT Interval. ULN means Upper Limit of Normal. WOCBP means Women of Childbearing Potential.

The list belongs to Section 10.14 (Abbreviations), which Claude is told to generate during Step 4 of the skill. Because the skill asks for a complete list specific to each protocol, the programmer should take her labels from the list in the draft she is working from.